**Looking up a Claude model's context window from PHP**

The context window of a Claude model can be read at run time with the Claude API PHP SDK, given the model's ID. One call fetches that single model, with no need to page through the full model list. The call is `$client->models->retrieve($id)`, and the property on its result that holds the context window is named `maxInputTokens`.

```php
$id = 'claude-opus-5-6';
$contextWindow = $client->models->retrieve($id)->maxInputTokens;
```